**Post-mortem question:** Our Java worker calls the Claude API inside a try/catch for `AnthropicInvalidDataException`. The exception still crashed a reporting step far outside that block. Did the catch fail?

**Answer:** The catch probably wrapped the wrong code. With default settings, the Anthropic Java SDK stays silent when a response arrives in a shape that differs from the expected type. `AnthropicInvalidDataException` appears only at the moment your code directly accesses the mismatched property, which in your case happened in the reporting step. A bad property that nobody reads raises nothing at all.

To make the check happen inside your try block, verify the whole response there:

```java
Message message = client.messages().create(params).validate();
```